An agent prints its working directory into the system prompt each time it calls the Claude API. Once the directory changes, the `system` text differs from the text under which earlier `thinking` blocks were produced, so those blocks fail the preserved-thinking prefix check on models that run it. Keeping the first rendering's bytes alongside the conversation and resending them unchanged removes the problem. Per-request templates and clock or environment lookups near the prompt builder are the usual suspects. The `prefix_diff.py` script flags this case as `system[i] changed at char N`, and its pattern word is `system_rerendered`.